**Q: My agent runs for hours and the history has grown large again since the last summary. How does repeat compaction work, and why might it throw a 400?**

On-demand compaction on the Claude API (beta `compact-2026-09-04`) allows a single `compaction` block per request, and that block stays at the front on every request after you adopt it.

To compact again, build a request whose `messages` start with the current block and add the field:

```json
"compaction": {"type": "summarize"}
```

When the new block comes back, it takes the first position and the old one is no longer sent. From then on, only the newest block goes out. One cause of a 400 is code that prepends the new block while leaving the previous one in place: any request carrying more than one `compaction` block is rejected.